Anthropic's "The founder's playbook: Building an AI-native startup" identifies three areas in particular where AI helps a startup function like a much larger organization. They are research, agentic coding, and automating workflows for key business operations. The playbook gives each a shorthand: an "on-call expert for every domain," "the engineer who's always available, never blocked," and an "on-demand, automated ops team."